Employees ask an IT help-desk bot in their team chat how to reconnect a printer, and they get several paragraphs when two sentences would serve. The bot runs on Claude Opus 5 through the Claude API. Its developer turned down the effort setting, expecting shorter replies, and the results were inconsistent.

This is known behavior for Claude Opus 5: its default user-facing responses can run long, and lowering the effort setting doesn't reliably shorten them. The remedy is to prompt explicitly for conciseness. The developer could write an instruction along these lines:

```text
Keep replies concise. Give the fix first, in a few sentences, and add background
only when the employee asks for it.
```

Claude Opus 5 is an exception here, since Claude's latest models are generally less verbose than previous ones. The Claude Opus 5 prompting guide has a sample instruction under "Response length and verbosity".